Claude Cowork can draft a recurring report when pointed at a template file and the places its content comes from, as described in Anthropic's Claude Cowork product guide. The guide's example is an engineering manager's weekly Friday update, which draws shipped items from an Asana board, key metrics from a CSV and blockers from a Slack channel. What comes back is a filled-in draft that matches the template's structure and is grounded in real files and real messages.